**Decision Guide: Which Use of Moody's Credit MCP Fits the Task?**

The Claude marketplace listing for Moody's Credit MCP names six uses for the product: credit analysis, risk management, relationship management, ratings advisory, investment research and market analysis. Each has its own stated aim, so a task can be matched to a use by asking what it is meant to accomplish.

- **If the task is to judge creditworthiness or to compare risk across issuers and instruments,** the matching use is credit analysis. Here Moody's Credit MCP gives access to comprehensive credit risk data and research.
- **If the task is to keep watch on credit risk,** the matching use is risk management, which relies on forward-looking measures and scenario analysis.
- **If the task is to prepare for informed engagement or for credit structuring,** the matching use is relationship management. The listing describes it as quickly evaluating credit health in support of those two activities.
- **If the task is to line up an issuer's details with ratings methodologies and peer benchmarks,** the matching use is ratings advisory.
- **If the task is to weigh relative value and risk,** the matching use is investment research, for which the product supplies data-driven assessments.
- **If the task is to assess broader market conditions,** the matching use is market analysis, which means analyzing sector trends and credit risk signals.

Two of these uses are easy to confuse because both speak of credit risk. Credit analysis is described in terms of assessment and comparison across issuers and instruments, while risk management is described in terms of monitoring.